Transcripts in Claude Managed Agents (beta) stay stored until the developer deletes them, so deletion by the developer is what ends their persistence. An agent that finishes its work, including work done through workflow runs (executions of agent-written programs that run many agents), still leaves a transcript behind. The resource that holds state in this way is the Managed Agents session, which is stateful.